**We reword our emails fairly often, so I'm curious: can an assistant using the Stytch plugin edit a template we already have, or can it only make new ones?**

It has a tool for editing. The Stytch MCP Server, offered through the Stytch plugin in the Claude marketplace, lets AI assistants manage a Stytch Project programmatically, and it handles Email Templates with four tools. `updateEmailTemplate` is the one for changing an existing template. `createEmailTemplate` makes a new template, `getAllEmailTemplates` retrieves all templates, and `deleteEmailTemplate` removes one. Email Templates are also one of the two examples, along with Redirect URLs, that the plugin's listing names when it describes what the server manages.